**The `display_result` parameter of `send_query()`**

`display_result` controls how `send_query()` presents its answer. The function is the main entry point of `research_agent/agent.py`, the Claude Cookbook module for a research agent built with the Claude Agent SDK for Python. The parameter defaults to `True`, which renders a styled HTML card in Jupyter notebooks. Setting it to `False` returns only the text result, for programmatic use:

```python
from research_agent.agent import send_query

result = await send_query("What is Anthropic?", display_result=False)
```